For working with locations, Claude has a pair of tools once it is linked to a Local Falcon account. The first, `getLocalFalconGoogleBusinessLocations`, refers in its name to Google Business locations; the second is `listAllLocalFalconLocations`. Both are part of the Local Falcon MCP server, the Claude marketplace plugin for the Local Falcon AI Visibility and local SEO platform.